A sysadmin tidying his SSH setup changes into `~/.ssh` and starts Claude Code there, expecting that Claude's shell commands still can't see his private keys.

Claude Code's Bash sandbox normally hides most of `~/.ssh` and other common credential locations from sandboxed commands (macOS, Linux, and WSL2, v2.1.341 or later). Three situations can let sandboxed commands read a hidden location anyway:

- Claude Code is started inside the location, as he just did.
- Write access to the location is granted, such as with `--add-dir` or `filesystem.allowWrite` in user settings.
- On Linux and WSL2, the location is created or replaced after a command starts.

To avoid these cases, he starts Claude Code from another folder, doesn't grant write access to `~/.ssh`, and on Linux leaves the folder in place while commands are running.